# Decision guide: did my Claude Code model switch happen?

Three messages can follow a `/model` request that didn't go fully as planned. The opening words tell you which model the session is running and where to look.

**Does it begin "Can't switch to the default model"?** The switch didn't happen. You asked for the Default model through the picker's Default row or `/model default`, and Claude Code refused under your organization's managed settings, the ones an administrator controls. The session keeps its model. What follows the colon names the blocker: `deniedModels`, `availableModels`, or settings that couldn't be read.

**Does it say "Model switch to <model> was blocked by a PreModelSwitch hook"?** Again nothing changed. A PreModelSwitch hook, which rules on model changes before they apply, didn't approve this one. Requests from an Agent SDK host or Remote Control get `Model switch blocked by a PreModelSwitch hook` and omit the target model. If the trailing reason is the hook's own text, such as `Opus 4.6 is retired for this project. Use a newer model.`, the hook gave it while denying the switch or asking for confirmation. Meet its request or select a model your hooks permit.

**Does it say "for this session only · couldn't save it as your default"?** The switch did happen. Choosing a model with `/model <name>` or `Enter` in the picker also saves it to `~/.claude/settings.json`, and that write failed. You are working on the model you picked, while the next session will start on the previous default.

| Message | Current session | Where the obstacle is |
| :- | :- | :- |
| Can't switch to the default model | Old model | Managed settings |
| Blocked by a PreModelSwitch hook | Old model | Hooks |
| Couldn't save it as your default | New model | User settings file |